**Q: We're rolling @Claude out to our team. I need to install a connection, hook up a GitHub repo and decide who gets write access. Where does the config-guide skill keep each of those topics?**

Each of your three tasks maps to its own reference file in config-guide, the @Claude configuration skill in the claude-tag-troubleshoot plugin.

Installing a connection is handled in `connections-and-presets.md`, which covers presets, connections (OAuth / MCP) and how to install one. The repo question goes to `github-and-instructions.md`, the file on GitHub repositories and custom instructions. For write access, look to `best-practices.md`: it deals with profile layout, read-only versus read/write access, and rollout, so it also addresses the team rollout you describe.